For Claude Platform on AWS, the async tools list names eleven models: Claude Fable 5.2, Fable 5.1, Fable 5, Opus 5.6, Opus 5.5, Opus 5, Opus 4.8, Sonnet 5.6, Sonnet 5.5, Sonnet 5, and Haiku 5.5. Async tools belong to the Messages API and let an application tell Claude that a slow custom tool is still running, then send its result in a later message. The list contains no Claude Mythos model, so Mythos 5.2, Mythos 5.1, and Mythos 5 are all outside it.